`sources` is a read-only attribute of the Anthropic Terraform provider's `anthropic_beta_claude_tag_slack_workspace` resource. For each Claude Tag setting, it reports the settings level that the value in `settings` comes from. It has one entry for each of six settings: `enabled`, `environment_id`, `guest_policy`, `instructions`, `model` and `reply_mode`.